**Once my MCP client opts into the Tasks extension, what responses do I actually have to handle?**

Plan for two on every supported request you send. SEP-2663 (created 2026-04-27) says a client that has negotiated the extension MUST be ready for either `CallToolResult`, the ordinary tool call result, or `CreateTaskResult`, a task handle that you poll for the outcome. The server picks per request, so you cannot assume one shape.

There is also an error case. If a `CreateTaskResult` arrives in response to a request type that does not support tasks, your client MUST treat it as an invalid response to that request. In SEP-2663, only `tools/call` supports tasks. That proposal is a historical record, and the current MCP specification takes precedence.